**Decision guide: move, edit, add or delete a memory?**

A Claude Managed Agents memory store (beta) keeps memories, each a piece of content at a path, so agents can reuse them in later sessions. When curating a store through the API, choose the operation by what should happen to the memory.

**The information is new.** Use create, `POST /v1/memory_stores/{memory_store_id}/memories`. It never overwrites, so it is not a way to revise something already stored.

**The text is wrong or outdated.** Use update, `POST /v1/memory_stores/{memory_store_id}/memories/{memory_id}`, with new `content`.

**The memory should stay but live elsewhere.** A rename is an update of `path`. This suits retiring last quarter's conventions to an archive directory while leaving them in the store. In Python:

```python
client.beta.memory_stores.memories.update(
    mem.id,
    memory_store_id=store.id,
    path="/archive/2026_q1_formatting.md",
)
```

**The memory should be gone.** Delete it:

```python
client.beta.memory_stores.memories.delete(
    mem.id,
    memory_store_id=store.id,
)
```

Deletion does not erase history. Memory versions, the immutable records written on every change, are owned by the store and not by the single memory, so they remain after the delete and the audit trail still covers the removed item.

Retention is the real difference between archiving by rename and deleting. A version is kept for 30 days from the time it is written. Recent versions of a memory that is still live are kept regardless of age, which is why a rarely edited memory might have history older than 30 days. A renamed memory is still live. A deleted one is not, so its versions fall under the 30-day window alone.